**The Auto mode review and LLM gateways for Claude Desktop on 3P**

The Auto mode review is traffic that an LLM gateway must pass through when it serves Claude Desktop on 3P (third-party). Despite its name, the requirement reaches two places. It affects Auto mode, and it also affects the review of shell commands in Manual mode. An administrator checks this along with the other gateway requirements before rolling Claude Desktop out.